A graduate student, Kenji, has microscope pictures saved as PNG files on his laptop and wants Claude to describe them. He opened one file in Python and now holds raw bytes, but he does not know how to turn them into something a request can carry.

The Claude API accepts image files as base64 data, a text encoding of the file's bytes. In Python, Kenji imports `base64`, opens the file in binary mode with `"rb"`, encodes the contents, and decodes the result to a string:

```python
import base64

with open("image.png", "rb") as f:
    image_bytes = base64.standard_b64encode(f.read()).decode("utf-8")
```

The string `image_bytes` then goes in the `data` field of an image block's `source`, next to `"type": "base64"` and `"media_type": "image/png"`. The 10MB limit per image is measured after this encoding step, so the encoded string is what has to fit.